**Binder Gauntlet: structure predictors for screening**

Binder Gauntlet, the de novo miniprotein binder skill in `anthropics/life-sciences`, requires at least two structure-prediction programs for screening. The choices are AlphaFold2-multimer (ColabFold), Boltz-2, Chai-1, ESMFold2 and Protenix. According to the guide, Claude, running the workflow in Claude Code, uses two of these predictors during design. The guide adds that, ideally, one or two more are held back for the final check.